A bike shop owner wants Claude to check her repair queue by calling a function she wrote. She planned to call it "check repair status" and asks what a minimal definition needs.

In the Claude beta Messages API, a custom tool (`BetaTool`) has two required fields. The `name` is how the model calls the tool and how it appears in `tool_use` blocks. It runs from 1 to 128 characters and must match `^[a-zA-Z0-9_-]{1,128}$`, so her spaces are not allowed. The `input_schema` is a JSON schema that defines the shape of the tool's input. It has `type: "object"`, with optional `properties` and `required`.

```json
{
  "name": "check_repair_status",
  "input_schema": {
    "type": "object",
    "properties": {"ticket": {"type": "string"}},
    "required": ["ticket"]
  }
}
```

The tool's own `type` is optional and can be `"custom"` or null.